**Programmatic or manual: choosing a mode for the MCP tunnel Helm chart**

The Anthropic Helm chart for MCP tunnels, a research preview feature of Claude Platform, can be provisioned in two ways, and the value `setup.enabled` separates them.

Programmatic access is the recommended mode. It requires a Workload Identity Federation rule for the cluster. The chart's setup component runs as a pre-install hook Job, so the install command blocks until the Job is done, and Helm cleans the Job up after a successful run. The domain needs no entry in your values: while `setup.enabled` is true, the chart takes it from the Secret that setup wrote and passes it along as a `-tunnel-domain` flag.

Manual provisioning suits teams that would rather not configure Workload Identity Federation. With `setup.enabled: false`, the chart never calls an API, the setup component stays off, and no cert-renew CronJob exists. You create the tunnel in the Claude Console and collect its token and domain there. Because nothing injects the domain, `gateway.config.tunnel_domain` becomes mandatory. You also generate your own CA, register `data/ca.crt` in the Console, and store `data/ca.key` durably and securely, since renewing means signing a new server certificate with that key.

The mode changes what goes into `values.yaml`, but the install command is identical in both:

```bash
helm install mcp-tunnel \
  oci://us-docker.pkg.dev/anthropic-public-registry/charts/mcp-tunnel \
  --version 2.1.0 \
  --namespace mcp-tunnel --create-namespace \
  -f values.yaml
```